**Q: Claude Sonnet 5.5 "system prompt" and "system card": same thing, two names?**

No. They are separate documents that happen to share a word.

The system prompt page shows the prompt Claude Sonnet 5.5 uses on claude.ai and the Claude apps. Its address is https://platform.claude.com/docs/en/release-notes/system-prompts/claude-sonnet-5-5.

The system card deals with safety evaluations and deployment decisions for Claude Sonnet 5.5. You'll find it at https://www.anthropic.com/document/claude-sonnet-5-5-system-card.

Pick by your question. "What prompt does Claude Sonnet 5.5 run with in the apps?" goes to the system prompt page. "How was it evaluated for safety, and what was decided about deploying it?" goes to the system card. The domains help you tell the links apart: the prompt page is on platform.claude.com and the card is on anthropic.com.